**`egress.gateway.apiServerCIDRs`: where its entries come from**

`apiServerCIDRs`, in `cma-values.yaml`, records the cluster's API endpoint for the egress gateway of self-hosted Claude Managed Agents on Kubernetes. One command prints the endpoint's addresses and port:

```bash
kubectl get endpoints kubernetes -n default
```

A port other than 443 also calls for `egress.gateway.apiServerPort`. Clusters where Amazon VPC CNI enforces network policy are the exception. There, `apiServerPort` remains `443`, and the list gains one more `/32` entry: the `CLUSTER-IP` that `kubectl get service kubernetes -n default` reports.